A security firm uses Claude Opus 5.6 for two jobs: drafting internal documentation and supporting work that it does under the Cyber Verification Program. Its Anthropic account team confirmed that it is eligible to use the model under legacy zero data retention (Legacy ZDR), and the developer is about to record both jobs as covered.

The confirmation may not stretch that far. Eligibility for Claude Opus 5.6 under Legacy ZDR might not extend to requests made under the Cyber Verification Program, which has its own rules for Legacy ZDR.

So the developer treats the two workloads separately. The documentation drafting is internal use, covered by the confirmation with no additional terms to sign. For the program requests, she reads the Cyber Verification Program's rules for Legacy ZDR before deciding how they are handled.